**Q: I was going to list the likely diagnosis codes in the check so clinical-note-extract could validate against them. The worker doesn't run checks, so it can't be influenced by them, right?**

That reasoning misses something. The worker, the subagent that extracts values from a note, does not run `check`, but it does read the whole schema, `check` included. For that reason Anthropic's clinical-note-extract skill, in the anthropics/healthcare repository, warns against putting the answer in `check`: an enum of candidate codes in `check.values` is a leak. The skill's own example handles a diagnosis differently. It describes the field as "primary diagnosis as the clinician stated it" and uses a `terminology` check with `"via": "icd10cm"`, so the code is looked up during validation afterward.